**New to self-hosted environments on the Claude API. Where do "work items" come from? Does Anthropic push them to my machine?**

They are queued, and your side pulls them. A work item is a unit of work in a self-hosted environment, represented in the beta API by the `BetaSelfHostedWork` object. Two events put one in the queue: a session is created, or a long-dormant session receives a new message. The environment worker then polls for work and executes it in a self-hosted sandbox. So a work item doesn't always mean a brand-new session; it can also come from an old session waking up. To end a work item, call the beta Stop Work endpoint, `POST /v1/environments/{environment_id}/work/{work_id}/stop`.